Choosing the right workspace is one of two things a company on Claude Platform does when it sends a request for a customer who holds their own bucket under Enterprise Frontier Safeguards. The request should also say whose it is, and that holds from the earliest trial call through production. What identifies the customer is their user profile ID, supplied on every request that goes through the linked workspace.